A team lead who maintains a shared research folder finds a new workbook of past results for a listed company. She wants to confirm that it is named properly and has every sheet it should.

For a public company, Step 1 of Task 2 (Financial Modeling) in the initiating-coverage skill, in Anthropic's anthropics/financial-services repository, has Claude create a file with this name pattern:

```
[Company]_Historical_Financials_[Date].xlsx
```

It holds five sheets in order: "Historical Income Statement", "Historical Cash Flow", "Historical Balance Sheet", "Historical Metrics" and "Notes". The first three carry all line items of their statements for 3-5 years. The fourth calculates ratios from those statements, and the fifth documents sources and limitations. The skill calls this file the foundation for the model, so she checks both the sheet names and the span of years.